When Claude searches the internet during a chat, what it shows is not limited to written answers and pictures. On models that support web search, including Fable 5.2 and Sonnet 5.5, the search results can also contain interactive content. Readers who want the details can find them in "Visual and interactive content" at https://support.claude.com/en/articles/13641943-visual-responses-and-interactive-widgets in the Claude Help Center.